**Why synced plugins ended up in `~/.claude/plugins/.trash/`**

Claude Code moves the plugins it synced from claude.ai into `~/.claude/plugins/.trash/`, and quits loading them, at the first start after syncing is switched off for a machine's terminal sessions. Downloads of those plugins cease as well. The switch is the `syncClaudeAiPlugins` setting, placed either in your user settings or in your organization's managed settings:

```json
{
  "syncClaudeAiPlugins": false
}
```

It covers every synced plugin at once rather than a single one.